**`videoOption` and `audioOption`**

`videoOption` and `audioOption` are the members of `ZoomVideoSDKSessionContext`, the join structure of the Zoom Video SDK for Windows, that set the starting media state. The first is a `ZoomVideoSDKVideoOption`, whose `localVideoOn` starts with video on. The second is a `ZoomVideoSDKAudioOption`, where `connect` connects to audio and `mute` starts muted. The Zoom plugin's API reference in Anthropic's knowledge-work-plugins repository defines them as:

```cpp
struct ZoomVideoSDKVideoOption {
    bool localVideoOn;                   // Start with video on
};

struct ZoomVideoSDKAudioOption {
    bool connect;                        // Connect to audio
    bool mute;                           // Start muted
};
```